**Q: What are the docstring expectations in anthropic-sdk-python? In particular, if my class docstring already explains the arguments, do I need them again on the constructor?**

You do. The repository's CLAUDE.md says constructor arguments are documented in the `__init__` docstring even when that repeats the class docstring, and the reason it gives is that IDEs then show them.

Two more rules apply. Docstrings are written in plain, complete sentences. And an attribute whose use isn't obvious, such as a lock or a completion flag, gets a short `"""` docstring directly under it saying what it is for.